Underneath Motley, the product that gives Claude shared metric definitions over a connected business database through the Motley AI marketplace plugin, there is an open-source semantic engine. The engine belongs to Motley and is called SLayer. The plugin's listing in the Claude marketplace states the relationship in one sentence: "Motley is built on SLayer, its open-source semantic engine."